Every Friday, a technical product manager at a games studio spends an hour scrolling through tickets, team channels and meeting notes to remember what happened that week. The stakeholder-update skill in Anthropic's Product Management plugin tells Claude to pull that context from whichever tools are connected. It refers to them by placeholders:

- `~~project tracker`: status of roadmap items and milestones, items completed since the last update, at-risk or blocked items, and sprint or iteration progress.
- `~~chat`: relevant team discussions and decisions, blockers or issues raised in channels, and key decisions made asynchronously.
- `~~meeting transcription`: recent meeting notes, discussion summaries, decisions and action items.
- `~~knowledge base`: recent meeting notes, decision documents and design reviews.

Each lookup applies only if that tool is connected. The skill points to CONNECTORS.md for checking which tools are connected.